A prompt of more than 100,000 tokens costs more when it is sent to Claude Haiku 5.5. A developer budgeting for very long prompts on the Claude API needs to account for that threshold on this model only. On the other Claude models, standard pricing applies to long-context requests, meaning requests that fill a large share of the model's context window.